Rising receivables use cash, so the change appears as a negative in operating cash flow; rising payables provide cash and appear as a positive. Depreciation and amortization and stock-based compensation are added back with a positive sign in the same operating block. Capital expenditure carries a negative sign under investing. Under financing, new debt is entered as positive, and both repayments of debt and dividends as negative. These are the signs that the 3-statement-model skill, in Anthropic's model-builder agent plugin, gives Claude for cash flow statements.